**Could a migration add features that our cloud provider doesn't offer?**

*We reach Claude through a partner-operated platform. My worry is that `/claude-api migrate` assumes the direct Claude API and inserts things we can't use.*

It doesn't assume that. Cloud platform detection is part of what the `migrate` subcommand of the `claude-api` skill does when moving code to a newer Claude model. If a feature is unavailable on a partner-operated platform, the skill skips the change for that feature. It also keeps platform-specific model ID formats intact during the model swap. On Amazon Bedrock, for example, IDs retain their `anthropic.` prefix.